Priya leads a small engineering team at a logistics firm, and she has heard that AI coding tools can help update old software. Before she proposes anything to her director, she wants to see the work done on actual code, and her schedule leaves no room for an event at a fixed time.

Anthropic's webinar "Modernizing Legacy Code with Claude Code" fits both needs. It is offered on demand, so she can watch it when she has time. Anthropic's Applied AI and Claude Code teams present it, and its demos show Claude Code modernizing real codebases. The featured speakers are Belinda Neal, Managing Director for Financial Services at Anthropic, Harsh Patel of Applied AI, and Morgan Lunt of Claude Code. Priya can find it at https://claude.com/resources/webinars/modernizing-legacy-code-with-claude-code.